An instructor building a single-cell workshop wants a reading list with one document per method plus some general setup material. The scvi-tools skill of Anthropic's Bio-Research plugin, which guides deep learning-based single-cell analysis, keeps such files in `references/`.

Nine are tied to models: `scrna_integration.md` (scVI/scANVI batch correction), `atac_peakvi.md` (PeakVI for accessibility), `citeseq_totalvi.md` (totalVI for protein+RNA), `multiome_multivi.md` (MultiVI for RNA+ATAC), `spatial_deconvolution.md` (DestVI), `label_transfer.md` (scANVI reference mapping), `scarches_mapping.md` (query-to-reference mapping), `batch_correction_sysvi.md` (advanced batch methods) and `rna_velocity_velovi.md` (veloVI dynamics).

Three are general: `environment_setup.md` covers installation, GPU and version info, `data_preparation.md` covers formatting data for any model, and `troubleshooting.md` lists common issues and solutions. Since the skill directs users to the reference file for detailed steps and code, she can assign the general files to everyone and one model file to each group.